`com.anthropic.models.messages.batches` is the Anthropic Java SDK package for the Batch API of the Claude API. It contains `BatchCreateParams`, `MessageBatch`, `BatchResultsParams` and `MessageBatchIndividualResponse`. The package name extends `com.anthropic.models.messages`, where the regular non-beta request and response types are kept, with a final `.batches` segment that the import has to include.

```java
import com.anthropic.models.messages.batches.BatchCreateParams;
import com.anthropic.models.messages.batches.MessageBatch;
import com.anthropic.models.messages.batches.BatchResultsParams;
import com.anthropic.models.messages.batches.MessageBatchIndividualResponse;
```